`--plugin-url <url>` tells Claude Code to fetch a plugin `.zip` archive from a URL and load it for one session, with no installation. There are two ways to supply more than one archive: repeat the flag, or place the URLs in a single quoted value with spaces between them. The quoted form looks like this:

```bash
claude --plugin-url "https://example.com/a.zip https://example.com/b.zip"
```